**When Claude Sonnet 5.5 says a tool result contained text posing as the user**

A user types a message while Claude Sonnet 5.5 is working, and the model disregards it or asks for confirmation, explaining that a tool result included text pretending to come from them. Placement is the thing to check. This can happen if the message arrived within a `tool_result` block or in a mid-conversation system message placed right after a tool result. The reaction comes from the model's training against malicious instructions in content it reads, a threat known as indirect prompt injection.